Yuki leads a five-person mobile team and keeps messaging new hires the name of a Claude Code plugin that everyone on the repository should use. She wants the choice recorded in the project itself.

She installs the plugin at project scope and commits the settings file `.claude/settings.json`:

```bash
claude plugin install formatter@my-marketplace --scope project
```

This is how to share a plugin with everyone who clones the project, but the commit doesn't finish the job for her teammates. Each person still has two things to do: add the marketplace, here `my-marketplace`, and run the same `claude plugin install` command with `--scope project` in their own clone. Yuki puts both steps in the team's onboarding checklist.